**Why a rejected token often fixes itself**

A data analyst named Tobias has a habit of restarting Claude Code whenever he suspects that the login to his reporting service has gone stale. He wants to know whether the ritual is needed.

His reporting service is an MCP (Model Context Protocol) server that he signed in to with OAuth, so Claude Code holds a stored token for it. When the server rejects that token with `401 Unauthorized`, Claude Code tries again by itself. If the stored login includes a refresh token, which is a credential used to obtain a new token, Claude Code refreshes the token and retries the request.

The retry can still fail. If the server rejects the second attempt as well, the `/mcp` command shows that the server needs authentication. Tobias then runs `/mcp`, selects the server and signs in from its menu.